A developer inspecting raw Messages API output from Claude Sonnet 5.6 may find blocks that carry a signature but nothing readable. That is the expected default and not a fault. The reasoning the model did is not shown, and neither are the progress updates that it wrote into those blocks between tool calls. Both are concealed because a Claude Sonnet 5.6 `thinking` block comes without text unless the `display` setting requests it.